**Worked example: price per token and cost per task for Claude Opus 5.5**

Anthropic's November 12, 2026 list prices for usage billed by the token, per million tokens (input / output), were $2 / $10 for Claude Sonnet 5.5, $4 / $20 for Claude Opus 5.5, and $8 / $40 for Claude Fable 5.2. Claude Haiku 5.5 cost $0.10 / $0.50 for prompts up to 100k tokens and $0.50 / $2.50 for longer prompts.

Take a hypothetical batch of work that uses 1,000,000 input tokens and 200,000 output tokens on every model:

- Haiku 5.5, all prompts up to 100k tokens: $0.10 + $0.10 = $0.20
- Haiku 5.5, all prompts longer: $0.50 + $0.50 = $1.00
- Sonnet 5.5: $2 + $2 = $4
- Opus 5.5: $4 + $4 = $8
- Fable 5.2: $8 + $8 = $16

The arithmetic assumes equal token counts. Anthropic's argument is that a more capable model can finish a task by doing less work, which can offset much of its higher price per token. On that basis it recommended Opus 5.5 as the "daily driver," the model left selected for research, analysis, memos, reports, spreadsheets, and decks, and asked people who use Sonnet daily to reconsider.

Effort level matters too. Anthropic says Sonnet 5.5 is faster and cheaper on well-scoped tasks with a clear brief, but its cost per task gets close to Opus 5.5's at higher effort. Users reaching for Extra high or Max should consider Opus 5.5.

One internal Anthropic test measured a whole task. Opus 5.5 analyzed a proposed merger of two fictional HR software companies, producing an Excel model and an executive presentation. It took 63 minutes against 93 for Claude Opus 5, at half the cost.